**Code review: a Python handler for streamed tool input from the Claude API**

Tool use lets Claude integrate with specialized applications. The evaluation set in the Claude Cookbook's Retrieval Augmented Generation guide (July 2, 2024), written in the Claude 3 era, counted it among Claude's key enterprise capabilities, along with a 200K token context window, multimodal input, and enterprise-grade security and data handling for sensitive information. The handler under review receives an event name and its payload from a Claude API stream and tries to recover a tool's input.

Submitted version:

```python
import json

def on_event(name, data):
    if name == "content_block_delta":
        return json.loads(data["delta"]["partial_json"])
```

**Comment 1: deltas come in two types.** According to that evaluation set, a delta is either a text delta, carrying a string of text, or an input JSON delta, carrying a fragment of the tool's input object in `partial_json`. The submitted code assumes that every delta is the second kind.

**Comment 2: parsing happens too early.** Tool use content blocks stream as partial JSON strings. The client has to collect them and parse only once `content_block_stop` has been received, since that is when the JSON is complete.

Revised version:

```python
import json

fragments = []

def on_event(name, data):
    if name == "content_block_delta":
        delta = data["delta"]
        if "partial_json" in delta:
            fragments.append(delta["partial_json"])
    elif name == "content_block_stop" and fragments:
        tool_input = json.loads("".join(fragments))
        fragments.clear()
        return tool_input
```

**Comment 3: consider the supported parsers.** The revision parses by hand to make the order of steps visible. Pydantic or the SDK helpers can do the parsing in its place. The handler also ignores text deltas, so an application that displays Claude's text needs a branch for them.